Hannah spent an afternoon writing careful instructions for an AI workflow that answers questions for her bakery. The instructions read well, and she wonders whether that is enough to switch it on.

Claude Academy's AI Fluency for Small Businesses course teaches one more step: practicing Discernment, a dimension of its 4D Framework, by testing the automation iteratively with real examples. The reason is that real-world testing reveals gaps that written descriptions miss. Hannah can pull actual customer messages from recent weeks, run them through the workflow and read each reply. If a message that asks two things at once gets only half an answer, she has found a gap. She revises her descriptions, runs real messages again and repeats the cycle.